*It worked ten times, then broke. One `bash` call exports a variable, the next reads it, and now it's empty. Claude Managed Agents, cloud environment, async tools.*

The ten successes were never guaranteed. In a cloud environment with async tools (Managed Agents beta, header `managed-agents-2026-04-01`), a thread's scripts share one shell, so environment variables and the working directory can carry over between calls, even between different scripts. That shell can restart at any time, so the state isn't something to rely on.

Have each call set what it needs:

```bash
cd /tmp/build && MODE=test ./run.sh
```

This also guards against the opposite surprise, where a call inherits a directory or variable that another script left behind.